Say your application decides whether an end customer is banned by reading their user profile, and it calls Claude through Claude Platform on AWS. That check can give a false all-clear. On that platform an open restriction or ban sometimes appears on the profile and sometimes stays hidden. In the hidden case, the response looks like a clean profile: `enforcement_actions` is empty and `enforcement_status` is `unrestricted`. Don't rely on these two enforcement fields there.